Every night, a cron job at a fantasy-football app prunes old stat lookups and reasoning from saved chats with its draft assistant. The pruning lags behind live conversations, and the developer wants the cleanup to happen as requests are made.

Context editing on the Claude API works that way. Its edits, tool use clearing (`clear_tool_uses_20250919`) and thinking clearing (`clear_thinking_20251015`), are applied in real time, on the server, before the prompt reaches Claude. Each strategy can be configured independently. The feature is in beta on every model and needs the header `context-management-2025-06-27`.

The requests involved are `/v1/messages` calls that include `context_management`, and that endpoint-and-parameter pair is also what the feature's data handling terms cover. Those terms are eligibility for zero data retention (ZDR), with restrictions applying to Covered Models, and no HIPAA eligibility.